**Design note: residency settings for a fleet of Claude Managed Agents**

Residency for Managed Agents (beta header `managed-agents-2026-04-01`) is divided between the workspace and the agent. This note sets out which setting owns which question.

*Policy belongs to the workspace.* It is managed through the Admin API, in the workspace's `data_residency` block. Two fields there concern inference. `allowed_inference_geos` names the geographies that agents may use, either as a list or as the literal `"unrestricted"`. `default_inference_geo` is the geography that unpinned agents inherit.

*The default carries the fleet.* Setting `default_inference_geo` correctly places every unpinned agent in the right geography with no per-agent configuration. The per-agent pin, `model.inference_geo`, is kept for a smaller group: agents whose residency must never depend on that default. Since the pin is enforced on every turn and not only at creation, it suits a guarantee that has to outlast changes made after the agent ships.

*Rosters are treated as a unit.* A multiagent roster consists of a coordinator and its member agents, and the pin must agree across all of them. Only two arrangements are valid: every agent set to the same geo, or every agent unset. Pinning one member therefore means pinning the coordinator and the other members to that geo too.

*Processing and storage are separate questions.* `inference_geo` covers where an agent's tokens are processed and nothing more. It does not limit what the agent can read, and it does not decide where data is stored. Storage geography comes from `workspace_geo`, a distinct workspace setting that is immutable. A compliance review needs both values, one for processing and one for storage.